**Decision guide: whether to enable `sandbox.allowNestedUserNamespaces` in Claude Code**

Claude Code can run commands inside a sandbox that restricts them. The setting `sandbox.allowNestedUserNamespaces`, placed in `settings.json` with the value `true`, permits those sandboxed commands to create user namespaces on Linux. Three questions help decide whether to use it.

**1. Are the sandboxed commands running on Linux?** Anthropic describes the setting as applying to sandboxed commands on Linux, so that is the platform where the choice arises.

**2. Does the work involve a tool that needs user namespaces?** Chromium is Anthropic's example, and tools like it need user namespaces to run. A developer who tests in a browser has the need that the setting was described for, and enabling it lets that developer leave the sandbox on. Where no such tool is involved, Anthropic's advice points toward leaving the setting off: "Turn it on only where you need it."

**3. Does anything depend on the sandbox's restrictions holding?** Anthropic calls the cost of the setting "a real tradeoff." With the value at `true`, code from a sandboxed command can end up running outside the sandbox, and Anthropic says not to rely on any of the sandbox's restrictions during that time. Work that counts on those restrictions conflicts with having the setting on.

The setting fits when the first two answers are yes and the third is no.